Versions 0.0.x of the `anthropic` crate are not Anthropic's Rust SDK for the Claude API. They belong to a community crate whose interface is different, and the official SDK (in beta) begins at 0.1.0. Cargo selects a 0.0.x release when the toolchain, or the `rust-version` that the project declares, is too old; the official SDK needs Rust 1.94.1 or later. Remove the crate, update whichever is outdated, then add it back:

```bash
cargo remove anthropic
# update the toolchain or rust-version
cargo add anthropic
```